**Q: What if I pick settings in the law-student plugin that contradict each other? And will fixing one thing drag me back through every setup question?**

Two guardrails of `/law-student:customize`, from the law-student plugin in Anthropic's claude-for-legal repository, cover this. If a change would make the study profile internally inconsistent, the skill tells Claude to flag the tension. Its example is a "summary-first" learning style combined with a "maximum pushback" Socratic setting. As for the setup questions, the rule is "One change at a time": Claude is told not to re-ask the whole cold-start interview, the intake that builds the profile on first run.